Reviewing a product launch deck, a manager named Yusuf dislikes one paragraph on slide 6 and nothing else. He keeps trying to describe its location in words: "the text on the left, under the second heading."

A comment in Claude Slides lets him point at it instead, and it's the tool meant for changing one part of a slide. The steps are:

1. Turn on comments.
2. Click the chart or text to be changed.
3. Write the request, such as "Shorten this to one sentence."
4. Keep **Send to Claude** checked and post the comment.

Claude makes the change and replies in the comment thread. One condition applies: sending a comment to Claude requires edit access to the deck. If the deck was shared with Yusuf without edit access, he can't send the comment to Claude.